Local Falcon's listing in the Claude marketplace puts the plugin's tool count at 37. It groups their coverage into five areas: geo-grid rank tracking, competitor intelligence, campaign management, Google Business Profile monitoring, and AI search visibility tracking. The listing goes on to claim that, with these tools, "Claude becomes a full-service local search and AI visibility analyst."